**Getting a conversation back after exiting or running `/clear`**

Neither quitting the Claude Code CLI nor running `/clear` puts the earlier conversation out of reach. You can go back to it, for example by opening the session picker with `claude --resume` or by using `/resume` inside an active session. This works because Claude Code writes every session to disk continuously during the work, in local transcript files.